A developer who has read the multi-agent results in the Claude Opus 4.8 system card may want to know how those agents were organized. Two orchestration patterns sit behind the results. In one, a team with a fixed number of agents exchanges peer messages by way of a common hub. In the other, subagents are spawned dynamically and run asynchronously. The shape of both appears as Python code in a Claude Cookbook recipe dated June 8, 2026, whose title is "Async multi-agent orchestration".